The tool search tool on Claude Platform, which lets Claude find and load tool definitions on demand, comes in two variants. The Regex variant, `tool_search_tool_regex_20251119`, has Claude construct regex patterns to search for tools. The BM25 variant, `tool_search_tool_bm25_20251119`, has Claude search with natural language queries. Both work on Claude 4.5 and later models, and each is declared as an entry in the request's `tools` list:

```json
{
  "type": "tool_search_tool_regex_20251119",
  "name": "tool_search_tool_regex"
}
```

```json
{
  "type": "tool_search_tool_bm25_20251119",
  "name": "tool_search_tool_bm25"
}
```